**I'm writing a support runbook. What are the typical reasons a customer-paid Linked billing request gets turned down?**

When Anthropic can't bill the customer, the Claude API refuses the request. For Linked billing, a beta feature of Claude Platform OAuth, the usual causes fall into three groups:

1. A limit was hit. Either the customer reached the monthly spend cap they set for your app, or their Claude organization reached its own monthly spend limit.
2. The customer's account has no credit that can pay for the request.
3. The connection between the customer's Claude organization and their user profile has ended, for example because they unlinked your app.

In none of these cases does the charge move to your organization.